**Questions and answers on the reach of Workload Identity Federation**

*What is Workload Identity Federation?*
Workload Identity Federation (WIF) is the Claude Platform feature through which a workload authenticates with an identity that it already has instead of a static API key.

*Which identities can a workload present?*
Anthropic lists an AWS IAM role, a GCP service account, a Kubernetes service account, an Azure managed identity, a GitHub Actions token and Okta.

*Is that list closed?*
No. Other OIDC-compliant providers work as well, because WIF is compatible with any identity provider that complies with OIDC.

*Which parts of the Claude API does WIF cover?*
It covers all Claude API endpoints.

*Does coverage extend to Anthropic's own tools?*
Yes. The endpoints remain covered when they are accessed through Anthropic's first-party SDKs, and the same holds for access through Claude Code.

*Can WIF be used for administration as well?*
WIF is compatible with the Admin API, which is used for organization management.

*How is access kept narrow?*
Access is set through federation rules, each of which binds an external identity, such as an AWS IAM role or an Azure managed identity, to a service account on the Claude Platform. A service account is a workload's own identity there. These rules support fine-grained scopes, which allow them to be configured for least-privilege access.